The Claude Academy course "Claude on Google Cloud" is divided into eight sections. They are Accessing Claude with the API, Prompt evaluation, Prompt engineering techniques, Tool use with Claude, Retrieval Augmented Generation, Features of Claude, Model Context Protocol, and Agents and workflows. Together they teach working with Anthropic models through Google Cloud's Agent Platform.